**Last week I made a deck with Claude, and now my manager wants changes. Where do I find it again? I'm on a paid plan.**

Look in the Artifacts tab. Artifacts are the outputs you create with Claude, including designs, decks, living documents, code, diagrams, and interactive tools. On paid Claude plans they are saved in the Artifacts tab so that you can keep editing and sharing them.

Since you are on a paid plan, your deck is saved there, and you can make the requested changes and share the updated version without rebuilding it. Colleagues who ask the same question should check their plan first, because this saving in the Artifacts tab applies to paid plans.